**How long does data from the retired Claude Security version stick around? One of our projects never got moved.**

Two dates matter. Starting January 21, 2027, Anthropic will delete the projects, findings and scan history stored in the earlier version, which was retired on November 23, 2026. Backups and scan session records may be kept longer. Projects already in the new experience aren't affected by this deletion. Your deadline is earlier than the deletion date: if you still need the findings from a project that wasn't moved, contact your account team or Support by January 12, 2027. Claude Security is available in beta on Claude Enterprise plans.